**Action Input for a LlamaIndex `QueryEngineTool`**

Action Input is the trace line holding the arguments that a LlamaIndex ReAct agent passes to a tool. For a `QueryEngineTool`, which wraps a retrieval query engine over documents, the Claude Cookbook ReAct agent tutorial (March 2, 2024, Python, Claude Opus 5.5) shows it with a single key, `input`, whose value is a plain-text question. This matches the tool descriptions, which say "Use a detailed plain text question as input to the tool." A call to the `lyft_10k` tool carried this:

```json
{"input": "What was Lyft's revenue growth in dollars and percentage in 2021 compared to 2020?"}
```